A Claude Tag session sometimes has to call an outside service that requires authentication. Claude Tag handles this without handing the secret to the session: the secret stays with the Bundle that the session uses, and Claude Tag attaches it to the session's requests to that service. The stored secret is called a Bundle credential, and the beta Create Bundle Credential endpoint of the Claude API adds one to a Bundle.